A team building a video-captioning service needed media tools that they wanted preinstalled, so they built their own container image for the place where agent commands run. Now they plan to route the agents' traffic through a proxy that fills in a transcription API key, and they ask whether their image needs a change.

It does. In self-hosted Claude Managed Agents, that proxy is the egress gateway, `cma-egress`. It stands between sandboxes and the internet and puts the real value of an environment variable credential into requests, while the sandbox holds only a placeholder. If you built your own sandbox image and use the gateway, start the worker through `cma-with-egress`.

The captioning team therefore updates how their image launches the worker so that it goes through `cma-with-egress`. They also add the transcription service's exact public hostname to the server's `egress.allowed_hostnames` setting.